**Holding the auto-compact window fixed in Claude Code**

To keep developers from changing the auto-compact window in Claude Code, an organization needs more than the managed `autoCompactWindow` key, because a developer can replace that default by passing `--autocompact` or setting `CLAUDE_CODE_AUTO_COMPACT_WINDOW`. Two session types, Desktop and self-hosted runner, follow a separate precedence rule and need separate attention. The control that limits the choice, and that wins over the flag as well, is a managed `env` entry defining `CLAUDE_CODE_AUTO_COMPACT_WINDOW`.